**Worked Example: Two Users and Claude's Usage Limits**

Anthropic states on claude.com that usage limits apply to Claude. How fast a user reaches a limit depends on three things: the model the user chooses, how long the chats are, and how large the files are. The following comparison shows how those three variables can differ between two people.

Suppose Dana and Marco both start on Claude's Free plan, which offers limited use and requires no payment.

Dana uses Claude to brainstorm names for a community event. Her chats are brief, and she attaches no files. Brainstorming ideas is one of the abilities Anthropic lists for Claude on its homepage.

Marco wants to understand an unfamiliar subject. He uploads several large files, asks Claude to work through them, and continues in one long conversation, later asking for a written summary and some code. Anthropic's list covers each of these requests: processing large amounts of information, helping users understand subjects, and generating text and code. The same list adds coaching people through difficult situations and simplifying busywork so they can focus on what matters most.

Checking the three factors:

1. **Model.** If Dana and Marco pick different models, that choice affects how fast each reaches a limit.
2. **Chat length.** Dana's chats are short and Marco's is long.
3. **File size.** Dana has no files, while Marco's are large.

Because they differ on the factors Anthropic names, the two can reach a usage limit at different speeds even though both are on the Free plan.